Before approving a new tool for his team, an engineering manager named Tomasz likes to see an inventory. One of his developers has asked to add Redocly support to Claude, and Tomasz wants to know which pieces come with it and whether any of them reaches an outside service.

The Redocly plugin for Claude lists eight items under "What's included." One is a connector named Redocly, which connects to redocly.com. The other seven are skills: `recheck-config`, `recheck-lint`, `redocly`, `redocly-api-docs`, `redocly-authoring`, `redocly-cli` and `redocly-lint-rules`. Two of them, `recheck-config` and `recheck-lint`, deal with recheck settings and with running `redocly recheck` on Markdown. The other five cover general Redocly setup and publishing, API reference docs, content authoring, the Redocly CLI and lint rules. Tomasz can therefore record one connector and seven skills for the plugin.